Ingrid oversees risk at a fund that holds a company facing a yes-or-no regulatory ruling on Thursday. A list of dates isn't enough for her; she wants the weekly note to say what those dates mean for the holdings.

The weekly preview produced under the catalyst-calendar skill, part of the equity-research plugin in Anthropic's anthropics/financial-services repository, ends with a part titled Position Implications. It covers three things: events that could move specific positions, any pre-positioning recommended, and risk management ahead of binary events, which are events with two opposite possible outcomes, like Thursday's ruling. The repository's README sets a limit on how to read this: nothing in the repository constitutes investment advice, the agents draft analyst work product for review by a qualified professional, and every output is staged for human sign-off.